**Two services, two beta lists, one mismatch error**

*Service A sends the first Claude API request and service B handles fallback retries. They share the body but each sets its own betas. B keeps getting an error about the request body.*

The differing betas are a likely cause, despite the wording. Fallback credit (beta, header `fallback-credit-2026-07-01`) compares the retry with the refused request, and betas count in that comparison. A beta present on only one of the two can fail the match with the same message as a body difference:

```text
fallback_credit_token: request body (including render-shaping fields such as tool_choice/thinking) does not match the original refused request
```

Pass A's beta list to B along with the body and the token, and send the same betas on both requests.